When claude.ai shows "Couldn't reach the MCP server" because the hostname resolves to a non-routable address, the server has to be exposed somewhere Anthropic's servers can contact it. You might move it to a cloud host that has a public IP, place a public reverse proxy in front of it, or open a tunnel to it. Each option supplies what a claude.ai connector requires: a publicly routable endpoint.